A weekly digest email at an insurance brokerage is supposed to mention every Claude add-on that appeared since the previous issue. The script remembers when it last ran and asks only for later entries, yet colleagues keep reporting omissions.

The timestamp is the flaw. In the Plugins API for Claude Enterprise organizations, a plugin might enter the results of `GET /v1/organizations/plugins` carrying a `created_at` earlier than the moment of the previous listing, so `created_at[gt]` can skip it. The dependable method is to fetch the full list, collect the `id` values, and compare them with the IDs from the earlier list. With the Python SDK and the `read:plugins` scope, for organization-owned plugins:

```python
client = anthropic.Anthropic()

plugins = client.organization.plugins.list(owner_type="organization", limit=20)
current_ids = {plugin.id for plugin in plugins}
new_ids = current_ids - previous_ids  # saved from the last run
```

Store `current_ids` for next week's comparison.